**Plugin pinning to git commit SHAs**

Plugin pinning, added in Claude Code 2.1.14, ties a plugin to a specific git commit SHA, the hash that identifies one commit. It allows marketplace entries to install exact versions. The 2.1.14 release also added search to the installed plugins list, where typing filters plugins by name or description.